To check a Claude API tool definition for protected health information (PHI), look at every property name, each value listed under `enum`, any `const` value, and any regular expression given as a `pattern`. None of these parts of `input_schema` may hold PHI. The rule belongs to strict tool use, the mode set by `strict: true`, in which the API compiles the schema and caches it apart from prompts and responses.